Finding the broken cells in an Excel workbook starts with the `error_summary` object, which is keyed by error type. For a `#REF!` error it might read:

```json
"error_summary": {
  "#REF!": {
    "count": 2,
    "locations": ["DCF!B25", "DCF!C25"]
  }
}
```

Here `count` is how many cells have that error and `locations` lists them. The surrounding JSON also carries `status` (either "success" or "errors_found"), `total_errors` and `total_formulas`. This output comes from `recalc.py`, the `xlsx` skill's recalculation script used by the dcf-model skill in Anthropic's anthropics/financial-services repository.